If `ANTHROPIC_API_KEY`, `ANTHROPIC_AUTH_TOKEN` or `ANTHROPIC_BASE_URL` is set in the environment where a Java program runs, the Anthropic Java SDK can pick it up in one line. The same line also honors the system properties `anthropic.apiKey`, `anthropic.authToken` and `anthropic.baseUrl`. For credentials, prefer the environment variable over a `-D` flag, since other users of the computer might be able to read the command line. The method that does this is `AnthropicOkHttpClient.fromEnv()`.

```java
AnthropicClient client = AnthropicOkHttpClient.fromEnv();
```